A customer of a furniture store opens a chat with "This is the third time I'm writing about this." Hannah, covering for a colleague on holiday, has never seen the name before and does not want to ask the customer to repeat the whole story.

The WooCommerce Customer Support by Chatway plugin for Claude has a skill for this moment, `chatway-customer-context`. It reviews a customer's history, previous issues and past interactions in Chatway before a response is written. The skill is meant for requests about customer history, repeat issues, account context or a handoff brief.

Hannah can ask Claude for this customer's history and any repeat issues, then write her answer knowing what came before. If she later passes the case back to her colleague, she can ask for a handoff brief.